A restaurant group's purchasing agent reorders produce on wholesalers' websites. It currently runs Claude Sonnet 5, and a ticket in the backlog reads "move every deployment to Claude Sonnet 5.6." Some deployments use Microsoft Foundry (hosted on Azure), and others use Amazon Bedrock.

The agent is built on the browser and computer use SDK toolsets, the beta Python and TypeScript SDK classes that let Claude work in a browser or on a desktop through the Messages API. Claude Sonnet 5.5 and Claude Sonnet 5 support the toolsets on all supported platforms. Claude Sonnet 5.6 is listed on all of them except Amazon Bedrock.

So the ticket can't be completed as written. The Azure-hosted Foundry deployments can move to Claude Sonnet 5.6, while the Bedrock ones stay on Claude Sonnet 5 or move to Claude Sonnet 5.5. If one model must serve both, Claude Sonnet 5.5 is listed on each.